Garbage collection of mounted files in Claude Managed Agents covers only the session-scoped copy, which is the duplicate that session creation makes of an uploaded file. That copy is collected along with its session. The original upload is outside this process and stays until you delete it by its own ID. With `uploaded` as the result of `client.beta.files.upload({ file })` in the TypeScript SDK, the call that removes it is:

```ts
files.delete(uploaded.id)
```